"Which cases will get worse?" has to be answered alongside "which cases will recover?" in any hill-climbing proposal that deletes part of a Claude-powered app's prompt. Reading eval transcripts makes the harm done by a block easy to spot, since it appears as actions. Errors the block heads off, and abilities it supports silently, never appear there. That asymmetry is the blind spot transcripts have for removals.